**A staging site with a public-looking name**

Kwame tests a web shop at `staging.example.com`. The name looks public but leads only to private addresses. In his Code sessions in Claude Desktop on third-party (3P), Claude asks before every click in the built-in browser.

In Claude Desktop 20.12914.0 or later, the question in a Code session on the device also offers **Always allow** for this kind of site. Kwame selects it and confirms the choice in a second window. Claude then reads, clicks, and types on that site in Code sessions without asking. In **Auto mode**, it also runs scripts there.

Where `mcpPersistentAlwaysAllowEnabled` or `autoModeEnabled` is `false`, the choice isn't offered and an earlier choice doesn't count. If Kwame never sees the option, there is another possible reason: it might not be available in organizations managed from the Enterprise Admin Console.